**How to review orchestrator-workers marketing copy before publishing it**

The orchestrator-workers pattern has one LLM plan several approaches to a task and other LLM calls, the workers, write one version each. The steps below draw on the sample run in the Claude Cookbook's Python tutorial for this pattern (December 19, 2024), which generated copy for an eco-friendly water bottle.

1. **Confirm that each version fits its assigned style.** The technical-specifications result was a Markdown document of headings and bullets spanning materials and construction, certifications, sustainability metrics, durability, dimensions, compliance testing and the supply chain. The benefit-practical result led with daily irritations like lukewarm coffee, then used brief bold-titled paragraphs on keeping drinks at temperature, surviving wear, convenience and cost savings, mentioning environmental gains along the way.

2. **Mark every detail that was absent from your input.** The request asked for a description of a new eco-friendly water bottle and came with an audience and three features. The output added a product name, "EcoFlow Pro", along with a model number, certifications such as ISO 14001 and NSF/ANSI 61, and a claimed net saving of 156 kg CO₂e per year. None of these came from supplied product data; the workers generated them. A spec sheet needs particular care at this step because it is made of numbers and named standards.

3. **Compare the versions against one another.** The technical and practical copy both specified 18/8 stainless steel, whereas the lifestyle copy called the material 100% recycled ocean-bound plastic.

4. **Resolve the conflicts yourself or add a step that does.** The tutorial's implementation prints and returns the worker results side by side and includes no synthesis call to make them agree.